**When a long Claude turn stops before it is finished**

A very long turn on the Claude API can be paused on the server side. In code built on `client.beta.messages.tool_runner` in the Anthropic Python SDK, this case needed separate handling: as of the Claude Cookbook zoom-tool notebook published November 22, 2025, the runner did not yet pick such turns back up. The notebook's remedy was a small outer loop that sends the transcript so far again, so that the turn carries on where it left off. The signal to watch for is the message's `stop_reason` field holding the value `"pause_turn"`.